`--max-items N` caps the total number of results that a list command returns in the Anthropic CLI (`ant`), the shell client for the Claude API. The cap matters because `ant` paginates list endpoints automatically and keeps following pages. The similar-looking `--limit` flag sets only the server page size, so it places no bound on the total.

```sh
ant models list --max-items 5
```

This command returns at most five results.